Holiday demand triples the traffic of a gift-basket description generator, and then calls start failing with HTTP 429. The developer's retry loop spins for an hour. A fallback that makes the company pay for the calls itself fails the same way.

The company uses linked billing, the Claude Platform OAuth beta that charges Claude API requests to customers' Claude organizations. The error code here is `enforced_spend_limit_reached`, which means that the company's own organization reached the monthly spend cap of its usage tier. Sending the request again doesn't help, even as one that you pay for.

Two things clear it: request a higher monthly spend cap for your organization, or wait until the next month begins (UTC). Stop retrying on this code. Customers can't fix it, because their spend cap for your app isn't the cause.